Pavel works in Claude Code sessions that Anthropic hosts in the cloud, and he uses an environment variable to adjust when long conversations get condensed automatically. He asks whether that override also governs his quick side questions and the memories that Claude Code saves on its own.

The variable is `CLAUDE_AUTOCOMPACT_PCT_OVERRIDE`. Claude Code 2.1.323 (November 12, 2026) narrowed its reach in Anthropic-hosted cloud sessions:

- It stopped applying to auto-memory extraction.
- It stopped applying to `/btw` in some sessions, though not all.
- The main conversation still follows it.

Pavel can leave the variable set, since the part he cares about most, the main conversation, behaves as he configured it. He shouldn't expect it to control auto-memory extraction, and he can't count on it for `/btw`. The change was reported for Anthropic-hosted cloud sessions only.